# Design note: the user record for an app that signs in with Claude

Our app uses signing in with Claude, a Beta Service on Claude Platform, and builds its user record from the claims in the validated ID token.

**Key: `sub`.** This claim is stable for a person's Claude account within one OAuth app, so it serves as our lookup key. It is pairwise, meaning that each app gets a different value for the same account. That holds for our own other apps too, so we can't join users across them on `sub`. The column holds up to 255 ASCII characters and compares case-sensitively. We treat the value as opaque and never parse it.

**Display name: `name`, nullable.** The full name arrives only if the authorization request includes the `profile` scope and the Claude account actually has a name. Screens must handle its absence.

**Account address: `email`.** We request the `email` scope, since the claim is missing without it.

**Verified flag.** `email_verified` also depends on the `email` scope. It has two states, `true` and absent, and is never `false`. At sign-in we record an absent claim as unverified. In Python, with `claims` as the validated token's payload:

```python
user = {
    "sub": claims["sub"],
    "name": claims.get("name"),
    "email": claims.get("email"),
    "verified": claims.get("email_verified") is True,
}
```

**Contact address, a separate column.** The `email` value can be an Apple relay address on `privaterelay.appleid.com` or `private.icloud.com`, and our messages might not reach it. When we see either domain, we ask the person for an address where we can contact them.